Testing the upper ceiling of Claude Opus 4.7 in evals is one of the cases for which Anthropic reserves a particular effort setting, along with work that is extremely intelligence-sensitive and where cost is not a concern. The setting yields some extra performance on genuinely hard problems. Anthropic cautioned in April 2026 that its returns diminish and that it makes overthinking more likely, so it should be a deliberate choice. In Claude Code, this effort level is named `max`.